**Q: Max concurrency for latency evals on a Claude app, yes or no? I want runs done fast.**

No. When an eval run is timed in order to measure your Claude app's latency, run it at a fixed concurrency, meaning a set number of requests in flight, and don't push that number to the maximum. This rule belongs to latency optimization, and it wins over the general hill-climb loop's habits whenever cutting latency is the goal you're iterating toward. In practice, choose the concurrency value before the timed runs begin and leave it unchanged for the baseline and for each configuration you time against it.